Nadia is writing a language server for her company's internal configuration language and plans to connect it through a Claude Code plugin. While debugging she added print statements that write progress messages to standard output, as she does in most of her programs.

Those messages have to move to stderr. Claude Code treats an LSP server's stdout purely as a stream of protocol messages, so a log line there is non-protocol output, and Claude Code disconnects a server that writes it.

Two size limits apply to what the server sends on stdout:

- Message headers: up to 64 KiB
- Message body: up to 32 MiB

Nadia should route every log statement to stderr, reserve stdout for the protocol, and keep her responses within both limits, since exceeding either one also ends the connection.